Mapping raw instrument output to the Allotrope Simple Model (ASM) means deciding, field by field, which ASM document each value belongs in: a serial number, a well position and an absorbance reading all land in different places. Anthropic's bio-research plugin, published in the anthropics/knowledge-work-plugins repository on GitHub, covers that decision in a reference file of its instrument-data-to-allotrope skill. That file is called the Field Classification Guide.